**`USE_BUILTIN_RIPGREP=0` on Windows**

`USE_BUILTIN_RIPGREP=0`, set with `rg` available on `PATH`, opts out of a Windows search improvement in Claude Code. That improvement came in version 2.1.352 (December 17, 2026), which made the Grep and Glob tools faster on Windows by reusing one search process, including on Bedrock, Vertex and Foundry.

```
USE_BUILTIN_RIPGREP=0
```